**A study tool for law school through the bar**

Law students at any stage between their first year (1L) and bar preparation have a dedicated plugin in Anthropic's claude-for-legal repository on GitHub. It drills them Socratically, helps with case briefs, outlines and flashcards, grades IRAC-format essays, prepares them for being cold-called in class, comments on their writing, and forecasts exams from earlier ones set by the professor. All of this runs in "learning mode" rather than "answer mode." Its name is the Law Student Plugin.